Anthropic's `build-mcp-app` skill gives a specific way to test an MCP app, meaning an MCP server that serves UI widgets, in Claude. The developer adds the server as a custom connector in claude.ai, using a Cloudflare tunnel for local development. The skill recommends this route because it exercises the real iframe sandbox and `hostContext`. It points to https://claude.com/docs/connectors/building/testing for more on testing.